**New seller here. I know how much I'd like to earn per item, but how do I get from that number to a price once Etsy's fees come out?**

Use the `price-for-target-profit` skill in Product Pricing for Etsy, a plugin in the Claude marketplace. As its listing describes it, the skill works out the Etsy price needed to earn a chosen profit or margin after all fees and costs. You choose the target, either as a profit or as a margin, and the skill finds the price that reaches it. It is meant for when a seller asks what to charge, how to price an item, what the minimum price is, or where break-even falls on Etsy.